One dashboard that brings together a country's key economic indicators, its yield curve and slopes, its real rates and its swap spreads needs several kinds of data. LSEG supplies tools for each kind: macroeconomic series, yield curves, inflation curves, swap pricing and historical prices. The partner-built LSEG Financial Analytics Plugin, found in Anthropic's anthropics/financial-services repository on GitHub, combines these tools in a single command called `/macro-rates`.